**Looking up requests to raise a spend limit**

Requests to increase a spend limit live at /v1/organizations/spend_limit_increase_requests, a path that is not nested under `spend_limits/`. A GET on that path gives a `SyncPageCursor[SpendLimitIncreaseRequest]`, and appending /{spend_limit_increase_request_id} gives a single `SpendLimitIncreaseRequest`. The accessor in the Anthropic Python SDK is shaped differently from the URL: it is `client.organization.spend_limits.increase_requests`, with `retrieve(spend_limit_increase_request_id)` for one request and `list(**params)` for the collection.

```python
increase_requests = client.organization.spend_limits.increase_requests
request = increase_requests.retrieve(spend_limit_increase_request_id)
page = increase_requests.list(**params)
```